To accept only signatures from the `publish.yml` workflow on the `main` branch of `anthropics/mcp-gateway` or `anthropics/tunnel`, an engineer verifying a Claude Enterprise MCP tunnel release gives cosign 3 or later an identity pattern and an issuer. Here they are applied to the signature of the proxy image:

```bash
cosign verify \
  --certificate-identity-regexp '^https://github\.com/anthropics/(mcp-gateway|tunnel)/\.github/workflows/publish\.yml@refs/heads/main$' \
  --certificate-oidc-issuer https://token.actions.githubusercontent.com \
  us-docker.pkg.dev/anthropic-public-registry/images/tunnel-gateway@<gateway-digest>
```

A full check also covers provenance, the chart, and `tunnel-client`. After a change of signing identity, look up the replacement `--certificate-identity-regexp` value on the MCP tunnel releases page.